Three kinds of resources relevant to a tunnel deployment live in the Claude Console: service accounts, federation rules and the MCP tunnels themselves (a research preview on Claude Platform). An organization that already defines session controls in its identity provider can have those controls govern the Console admins who edit these resources. The way to do so is to enable SSO, single sign-on, for the organization.